A home automation hub has hundreds of device commands, so its developer built a finder tool that answers Claude by pointing at the relevant ones. The finder is slow, and its first reply is marked as still in progress. The Messages API rejects that with a 400 error containing ``a `tool_result` that holds a `tool_reference` block``.

The pointers are `tool_reference` blocks, and a call that returns them accepts one result only. A running result (`status: "running"`) or a late result, as used by async tools, can't have such a block in `content`, even as the only block.

Since the call's first result caused the error, the developer sends one final result in its place once the finder has finished. That result holds only the `tool_reference` blocks. Text, an image, or a document beside them returns the 400 error `cannot be mixed with other content`.